Installation won't stop a C# developer from pairing `Anthropic` 13.0.0 with an older companion package; any trouble can wait until the program runs. To avoid that while adopting Claude API version `2026-10-21`, upgrade the companion to 1.0.0, the version that needs `Anthropic` 13.0.0, in the same change. The packages concerned are `Anthropic.Mcp`, `Anthropic.GoogleCloud`, `Anthropic.Aws`, `Anthropic.Foundry`, `Anthropic.Vertex` and `Anthropic.Bedrock`. Calls to models numbered 4.6 or lower on Amazon Bedrock are exempt from the upgrade and stay on today's SDK version.